# Support ticket: "Half of Claude's replies are gone from this transcript"

**Reported:** A developer at a Claude Enterprise organization fetched a long Claude Code session from the Compliance API's local session messages endpoint. The organization has a finite retention period. Three spots looked broken.

**Spot 1: two bracketed messages, then user messages with no replies before them.**
The client compacted its context here, meaning it rewrote the conversation history it sends. The endpoint inserted a marker at that point and would normally continue with the new content. Because retention is finite and the new content contained assistant messages, everything through the last of those assistant messages was withheld, which the second marker notes. The user messages after that point remain, followed by the rest of the session.

Both markers have `provenance.type` `synthetic_marker`. The endpoint generates such records, as it does the `[system prompt content not shown]` stand-in, so their `model` is `null`.

**Spot 2: an empty assistant turn that the user remembers seeing begin.**

```json
{"type": "content_unavailable", "reason": "client_aborted"}
```

With this `provenance`, the client canceled or dropped the connection before the response finished. The response was not captured, and text that had already streamed is left out. Only assistant-role turns get this reason.

**Spot 3: one empty turn with reason `not_captured` among normal turns.**
The developer concluded that nothing was ever stored. The reason doesn't support that conclusion: it says no content is available for the turn, and content that Anthropic's data-handling policies withhold from the Compliance API is labeled identically, including individual turns.

**Resolution:** All three spots are expected endpoint behavior. The developer's viewer now displays the provenance type and reason for each record.